**`bash_code_execution_tool_result`**

`bash_code_execution_tool_result` is a content block in a Claude Messages API response that reports a bash code execution outcome. It has a `tool_use_id` and a `content` that is either a `bash_code_execution_tool_result_error` or a `bash_code_execution_result`. The result shape holds `stdout`, `stderr`, a numeric `return_code`, and a `content` array of `bash_code_execution_output` blocks, each with a `file_id`.

```json
{
  "type": "bash_code_execution_tool_result",
  "tool_use_id": "...",
  "content": {
    "type": "bash_code_execution_result",
    "stdout": "...",
    "stderr": "",
    "return_code": 0,
    "content": [{"type": "bash_code_execution_output", "file_id": "..."}]
  }
}
```